**From a pile of chunks to the ones that matter**

Suppose a report has been split into pieces and a user asks, "How many bugs did engineers fix this year?" Some pieces relate to that question and others do not, so the application has to search across all of them and pick out the most relevant. That search for relevant chunks comes directly after chunking in a retrieval-augmented generation (RAG) pipeline, the order taught in the Claude Academy course "Building with the Claude API".